`error.message` in a Compliance API error body is stable enough to copy into a runbook, but it might be reworded over time. Code that handles errors should therefore branch on the HTTP status code and `error.type`, which are part of the API contract. The message is used to separate errors only in a few cases: responses that share a status and type and carry no `error.details.error_code`.